**crm-autopilot: deal resolution in the log-call example**

The crm-autopilot skill of Anthropic's small-business plugin resolves the deal in its log-call example by way of the attendee who already exists as a HubSpot contact. In the made-up data that attendee is Sarah Lin, and Acme Q2 Expansion is her only open deal. With a single open deal on the existing contact, the example calls the match unambiguous and logs the call activity on that deal. Deal resolution happens in step 3, "Resolve contact + deal", alongside the attendee lookups.